**I pass no betas to `client.beta.files` in Python, yet Claude's Files API still returns the old beta shapes. How do I stop the SDK sending that header?**

Earlier SDK releases send `files-api-2025-04-14` from the beta namespace even when you pass no beta names. Switch to the stable namespace:

| SDK | Call this | In place of |
| --- | --- | --- |
| Python, TypeScript, Ruby | `client.files` | `client.beta.files` |
| C#, Go | `client.Files` | `client.Beta.Files` |
| Java, Rust | `client.files()` | `client.beta().files()` |
| PHP | `$client->files` | `$client->beta->files` |

Staying on the beta namespace gets you off the header only on releases that no longer send it. For the Python SDK, that starts with release 1.2.0.